Before every commit, Tomasz pastes the same paragraph into Claude Code asking it to run the tests and the linter. His teammates have noticed and keep asking him to send the paragraph over chat.

A custom skill replaces that habit. In Claude Code, a skill is a reusable workflow saved as a file at this path:

```
.claude/skills/<name>/SKILL.md
```

Saving the file creates a `/name` skill, so a folder called `ship` gives Tomasz a `/ship` skill that runs tests and lint before committing. Skills are plain Markdown, which means colleagues can adopt one immediately. Anthropic's Claude Code champion kit suggests posting your most useful `SKILL.md` file with a one-line description of what it does, and estimates roughly five minutes of effort per skill.